Who runs what? A solo founder making a sheet-music transcription app needs that answer before sketching her agent's architecture, since she has little time for servers today but expects to hire later.

Claude Managed Agents offers three hosting options, and each name says what you host. With cloud sandboxes, the default, Anthropic hosts the sandboxes, the service, and the model. With self-hosted sandboxes, you take over only the sandboxes, the isolated workspaces where tools run, while the service and model stay at Anthropic. With self-hosted Managed Agents, you host both the sandboxes and the service (API, agent loop, and storage), and the model runs at Anthropic or at a provider you choose.

The default leaves her none of the three parts to host. The third option is the only one with a choice of model provider, and access to it goes through an Anthropic account team.